When the wage-hour-qa skill from Anthropic's claude-for-legal employment-legal plugin produces a back-pay calculation, it has Claude show the math by printing the formula and the inputs explicitly. The reason it gives is that a number without the formula is not usable by a wage-and-hour lawyer. Its formulas, where OT means overtime, are:

```
Regular rate    = (straight-time wages + non-discretionary bonuses + other non-excluded comp) ÷ total hours worked
OT premium owed = 0.5 × regular rate × OT hours    [if straight time already paid for OT hours]
                = 1.5 × regular rate × OT hours    [if OT hours were unpaid]
```